"This Outlook client doesn't support Microsoft Graph sign-in" on the Claude for Outlook setup screen means that this client cannot use triage, search, or free/busy lookups, and admin approval will not help. Those features require updating Outlook to a current Microsoft 365 subscription version or using Outlook on the web. Unless the organization requires a sensitivity label check, reading and drafting on the open email still work, so select "Continue without mailbox access" to keep going.